Compare what the Anthropic Terraform provider can use on Claude Platform on AWS with what it can use on Claude Models on Google Cloud (Anthropic managed), and the lists match except for three entries. All three belong to Google Cloud only. One is a resource for deployments, `anthropic_beta_deployment`, which calls a beta API. The other two are data sources for rate limits, `anthropic_rate_limits` and `anthropic_workspace_rate_limits`. A configuration for AWS shouldn't count on any of them.